**How many tools does the Local Falcon plugin give Claude, and what areas do they cover?**

The count given on Local Falcon's Claude marketplace listing is 37 tools. The listing says they span five areas: geo-grid rank tracking, competitor intelligence, campaign management, Google Business Profile monitoring, and AI search visibility tracking. With those tools, the listing claims, "Claude becomes a full-service local search and AI visibility analyst." That sentence is the listing's own characterization of the plugin. Two of the named tools show how the areas map to tool names: `createLocalFalconCampaign` fits campaign management, and `getLocalFalconCompetitorReport` fits competitor intelligence.